Ownership by the whole organization, rather than by a single workspace inside it, is what defines the webhook resource created at `/v1/organizations/webhooks` in the Claude API. A developer who asks which workspace such a webhook is attached to will find that it is attached to none of them: the organization holds it. This beta resource, which Anthropic enables one organization at a time and does not offer where HIPAA readiness is enabled, is the organization webhook endpoint, and requests for it send `anthropic-beta: webhooks-2026-10-07`.